**Should any 400 on a fallback retry make me throw the token away?**

*My handler currently blames the token for all of them.*

Look at how the message begins before blaming anything. In fallback credit (beta, header `fallback-credit-2026-07-01`), every error about the token starts with `fallback_credit_token:`. A 400 without that prefix is the fallback model's own validation of your request, so the token isn't what it is complaining about. Token errors are normally 400 `invalid_request_error` responses, which means status and type alone can't separate the two groups. There is an exception to the status: `fallback_credit_token: redemption temporarily unavailable` arrives as a 529 `overloaded_error`. Even among prefixed errors, many have a fix that keeps the token.